A wine-pairing app's engineer cancels a pending deletion of an AWS KMS key, yet reads from and writes to the Amazon S3 bucket it encrypts still fail. The cancellation was only half the fix: AWS leaves the key disabled afterward, so it must also be enabled.

The bucket is customer-owned storage for Enterprise Frontier Safeguards (EFS, in beta). Disabling its KMS key or scheduling the key's deletion makes writes and reads start to fail, so neither should happen for as long as the bucket is kept.

A key that was merely disabled needs only to be enabled again. A scheduled deletion must be canceled before the chosen waiting period, 7 to 30 days, runs out. Had the engineer missed that date, AWS KMS would have deleted the key, and nobody could read what it encrypted.